`ToolUseID` on `anthropic.BetaManagedAgentsUserToolConfirmationEventParams` tells a Claude Managed Agents session which paused tool call your answer refers to. In the Anthropic Go SDK (beta namespace), set it to the `ID` of the streamed event whose permission evaluated to `ask`. Put the decision in `Result`, wrap both in `OfUserToolConfirmation`, and submit the event through `client.Beta.Sessions.Events.Send`.

```go
current := stream.Current() // the event that carried the ask
if _, err := client.Beta.Sessions.Events.Send(ctx, session.ID, anthropic.BetaSessionEventSendParams{
    Events: []anthropic.BetaManagedAgentsEventParamsUnion{{
        OfUserToolConfirmation: &anthropic.BetaManagedAgentsUserToolConfirmationEventParams{
            ToolUseID: current.ID,
            Result:    anthropic.BetaManagedAgentsUserToolConfirmationEventParamsResultDeny,
        },
    }},
}); err != nil {
    panic(err)
}
```